**Q: We'd love for Claude users to discover our product. Where do they look for integrations, and does Anthropic's startup program help us get there?**

The place to be listed is Claude Marketplace, where people using Claude find connectors and plugins. According to Anthropic's October 6, 2026 announcement about Claude Startups, its program for founders building on Claude, an approved listing puts a product in front of those users across Claude's apps. Members of the program get hands-on help building their listing and submitting it for review. The benefit covers assistance with those two steps, and it is approval in the review that gives a listing its reach among Claude users.